**What is the PDF Viewer plugin in Anthropic's knowledge-work-plugins repo actually for?**

The PDF Viewer plugin, kept in the anthropics/knowledge-work-plugins repository on GitHub, opens PDFs in a live interactive viewer where you can view, annotate and sign them. Typical jobs are marking up a contract, filling in a form while getting visual feedback, stamping an approval on a document and placing a signature. When the work is finished, you download the annotated copy. The repository holds Anthropic's own plugins, which are built for Claude Cowork and are also compatible with Claude Code.